**Comparison: three Claude models at Perplexity**

Anthropic's customer story about Perplexity, the conversational answer engine, described how the company gave different Claude models different roles. The performance claims below are Anthropic's, as stated in that story.

| Model | Tier at Perplexity | What the story claimed |
|---|---|---|
| Claude 3 Haiku | Free | It was the fastest and most cost-effective model for its intelligence category, and it can read a data-dense research paper with charts and graphs in less than 3 seconds. |
| Claude 3 Opus | Paid | It outperformed its peers on most common evaluation benchmarks for AI systems and was 2x more accurate than Claude 2.1. |
| Claude 3.5 Sonnet | Paid | It offered intelligence similar to Claude 3 Opus and was 2x faster than Claude 3 Opus. |

The two "2x" figures measure different things against different baselines. The figure for Claude 3 Opus concerns accuracy, and its point of comparison is Claude 2.1. The figure for Claude 3.5 Sonnet concerns speed, and its point of comparison is Claude 3 Opus.

In the free tier, Claude 3 Haiku let Perplexity give users a high-quality experience without affecting the company's financial sustainability. Paid users could choose between Claude 3 Opus and Claude 3.5 Sonnet, a more premium offering aimed at people who need the most advanced reasoning capabilities and want top performance. Anthropic's story added that the speed of Claude 3.5 Sonnet, together with its cost-effective pricing, made it ideal for complex, context-sensitive tasks.